A developer at a game studio is writing typed models and test fixtures for a provisioning service. The service makes new teams in the studio's Claude Enterprise organization, and she needs to know what comes back so she can save the right fields.

Creating a group with the Admin API call `POST /v1/organizations/rbac_groups` returns an object of this shape:

```json
{
  "type": "rbac_group",
  "id": "rbac_group_01UvWxYzAbCdEfGhIjKlMn",
  "name": "Engineering",
  "source_type": "direct",
  "role_ids": [],
  "created_at": "2026-07-09T18:00:00Z",
  "updated_at": "2026-07-09T18:00:00Z"
}
```

The `id` carries the `rbac_group_` prefix and is the value that later rename, delete and membership requests put in their path. `source_type` is `"direct"` because the enterprise created the group itself; groups from an identity provider show `"scim"`. The `role_ids` array is empty because a new group has no roles attached. Two timestamps, `created_at` and `updated_at`, complete the record.